# Diagnosis: programmatic tool calling is enabled, but token use did not fall

**Symptom.** A returns assistant on the Claude API lets Claude call its tools from the code execution container (tool version `code_execution_20260120` or later). Costs stayed flat or rose slightly.

**First suspect: the calls depend on reasoning.** The assistant looks up an order, Claude judges whether the item qualifies, and only then does it pick the next tool. When each call waits on Claude's reasoning over the previous result, a script cannot skip the model round trip. Anthropic measured this shape internally on a production Claude model with τ²-bench, whose airline, retail and telecom tasks make one or two sequential calls per turn. Scores did not move, and cost was roughly 8 percent higher.

**Second suspect: there was little to save.** Tool results returned to programmatic calls are left out of input and output token usage, and only the final code execution result and Claude's response are counted. An order lookup that returns three short fields removes almost nothing from that count. Container startup and script generation still add their small fixed overhead, which can outweigh the gain when calls are few and responses small, most of all on a conversation's first turn.

**Also check pricing.** The feature uses the same pricing as code execution.

**How to confirm.** Take a sample that represents real traffic. Send it with `allowed_callers` on the tools, send it again without that field, and compare billed input tokens. This comparison is the step to take before a broad rollout whenever the fit is unclear.